**Zoom breakout room permissions by role**

The permissions table in the Zoom plugin's breakout rooms reference compares the host, co-hosts and regular participants of a Zoom meeting. Hosts and co-hosts alike can create breakout rooms, open them, close them, assign participants and broadcast messages. Moving participants between rooms is reserved for the host, and co-hosts cannot do it. A regular participant is allowed none of these six actions.